"Keep it current" is the fourth of five principles in the `documentation` skill of Anthropic's Engineering plugin. The skill supports it with a single claim: "Outdated docs are worse than no docs". The skill's own description says it is for maintaining technical documentation as well as writing it.